Amara, an automation engineer, has AWS sign-in working in her GitLab job and now needs the command that does the work. Some runs will receive a task from a comment listener, while others will be started by hand with no instructions.

The script of the Amazon Bedrock job example for Claude Code GitLab CI/CD (beta, maintained by GitLab) handles both:

```yaml
script:
  - /bin/gitlab-mcp-server || true
  - >
    claude
    -p "Task: ${AI_FLOW_INPUT:-'Implement the requested changes and open an MR'}"
    --permission-mode acceptEdits
    --allowedTools "Bash Read Edit Write mcp__gitlab"
    --debug
```

The first line starts an optional GitLab MCP server if her setup provides one, and `|| true` lets the job continue otherwise. The prompt uses `AI_FLOW_INPUT`, a variable that a listener passes through the pipeline trigger API, and falls back to a default task asking for changes and a merge request (MR). The remaining flags set the `acceptEdits` permission mode, the allowed tools and `--debug`.